Noor writes grant applications with Claude Pro and often clicks the little thumb icon when an answer is especially good or bad. She wants a full picture of when her conversations might feed into improving Anthropic's models, and whether those clicks count.

They do. For Claude.ai consumer offerings such as Free, Pro and Max, Anthropic may use chats or coding sessions to improve its models in four cases:

1. The user chooses to allow Anthropic to use chats and coding sessions to improve Claude.
2. A conversation is flagged for safety review.
3. The user has explicitly provided materials, for example via the thumbs up/down feedback button.
4. The user has otherwise explicitly opted in to training, for example by joining the Trusted Tester Program.

Noor's feedback clicks fall under the third case, which is listed separately from the general permission in the first.